A reconciliation script at a publishing house raises an alarm every night. An admin counts the security controls visible in claude.ai, the script counts those returned by the API, and the totals differ. A few sign-offs on screen also have no match in the API data.

The mismatch does not have to be a bug in the script. Security posture, which compares an organization's Claude settings with Anthropic's recommended controls, appears in three places: the page in claude.ai Organization settings, the Compliance API results endpoint, and the Compliance API Activity Feed. These do not always show the same thing, because the endpoint's response leaves out some controls and some attestations (people's recorded statements about controls).

The script should not require an exact match among the three. A control or attestation missing from the endpoint's response can still exist on the page.